A coordinator at a relief charity needs tools that fit how his field teams work, and he asks whether emergency or medical groups have made such software for themselves.

Anthropic's case study on Lovable, which builds apps from plain-language descriptions, reported two cases. A team in Portugal built a coordination platform on Lovable to respond quickly to multiple weather emergencies. Separately, Doctors Without Borders staff working in the Amazon jungle run scheduling and inventory on software they built, and they adjust it themselves as they use it.

The two cases address different parts of his question. The Portugal team's platform concerns fast coordination during emergencies, while the Doctors Without Borders example shows field staff both building their operational software and changing it during use.